To find out what kind of actor produced a Security posture activity once it is stored in Open Cybersecurity Schema Framework (OCSF) 1.6.0 form, read `unmapped.actor.type`, which preserves the Anthropic Compliance API's `actor.type`, as in `"unmapped": { "actor": { "type": "user_actor" } }`. The OCSF `actor` attribute itself is carried by an optional attribute set, known as a profile. That profile is `host`, and your pipeline adds it to `metadata.profiles`.